**Q: Writing a runbook for connect token rotation. We have three installs of the same Claude Enterprise MCP tunnel. At which step does the revoke go?**

Put it last. The connect token is the credential that the tunnel client in each install of the tunnel stack reads at startup, and an install disconnects when the token it uses is revoked. Order the runbook like this:

1. An Owner or Primary Owner creates the new token in claude.ai and leaves the old one active.
2. You switch all three installs to the new token.
3. When no install uses the old token any longer, the Owner revokes it.

If the revoke happens after only two installs have moved, the third one disconnects. This order covers routine replacement; a leaked token calls for the leaked-credential response instead.